**Same removal, two workspaces, opposite results**

After a developer is removed from a Claude Console organization, a key he generated in the production workspace continues serving requests, while a key he generated elsewhere no longer authenticates. The first result is the normal rule, since user removal leaves workspace API keys active. The second comes from a workspace that ties each key to its creating member, so the key ends with that person's membership. That workspace is the Claude Code workspace.